**Our Owner disabled personal environments for Claude Code cloud sessions. I spent ages configuring mine. Is it gone for good?**

No, it hasn't been removed. When an Owner on a Team or Enterprise plan turns off personal environments (the Anthropic-hosted cloud environments that each belong to one person), yours are still saved in **Settings > Code**, at https://claude.ai/settings/claude-code#cloud-environments.

What changes is whether you can use them. While the setting is off, new cloud sessions, runs of cloud scheduled tasks, and project threads can't start in a personal environment, so select a shared or self-hosted environment for those. A session that was already running in your personal environment can continue until it's idle, and then it can't run commands or reach its files.